To learn the model, provider, system prompt, tools and output shape behind a Claude feature, look for the code path that converts what a user submits into the result being judged. Depending on the project, that may be a script, an endpoint or a single function. Agreeing on this piece of code settles what the eval actually tests. Its name is the flow's entry point.